**A `null` value in the Claude Code `renames` map**

In the top-level `renames` map of `marketplace.json`, `null` marks a plugin as gone:

```json
"renames": { "legacy-linter": null }
```

For a user who still has that old name enabled, Claude Code drops the old key from the user, project, and local settings scopes. The user then sees a notice naming the marketplace, such as `Removed from the "your-marketplace" marketplace`.